**Why archiving precedes shutdown for a compromised MCP tunnel**

An attacker's tunnel client could end up as the sole connected client if your own stack goes offline while the MCP tunnel is not yet archived. Claude Enterprise's compromise response avoids this by fixing the sequence. First an Owner archives the tunnel, which closes its connections. Right after that, the engineer who runs the stack carries out the step of stopping the tunnel stack, whose commands cut any calls that are still open.